**Decision guide: matching a task to Dataiku Headless**

This guide checks a task against what the Claude plugin marketplace listing for Dataiku Headless says the plugin does.

*Does the task involve Dataiku?* The plugin exists to link an agent with Dataiku, so the check starts with whether the work takes place there.

*Does the agent need to build something?* According to the listing, an agent using Dataiku Headless can drive Dataiku Cobuild, and what Cobuild is driven to build are project-level assets. A task that calls for creating such assets falls under this part of the plugin.

*Does the agent need to look at what is there?* Inspection is the plugin's other stated function, carried out with typed MCP (Model Context Protocol) tools. The listing names these targets:

- projects
- datasets
- recipes
- ML
- agents

A request to examine a dataset or a recipe, for example, matches this list directly.

*Does the task need both?* One plugin covers the two activities, so an agent that has to inspect a project and also build assets through Dataiku Cobuild finds both in Dataiku Headless.

*Who made it, and how is it marked?* The maker credited in the marketplace is Dataiku itself. The entry is also marked "Anthropic verified".